An Enterprise Admin API key carries scopes, which are the permissions that the organization's primary owner selects when creating the key in claude.ai. One such key can serve a workflow that calls both the Usage and Cost Analytics API and the Claude Enterprise Spend Limits API, provided it holds the scopes of every API called. The cost endpoint of the Usage and Cost Analytics API requires `read:analytics`. On the Spend Limits API, `GET` endpoints need `read:spend_limits`, while `POST` and `DELETE` endpoints need `write:spend_limits`.